`message_start` and `message_stop` are the boundary events of a Claude Messages API stream. `message_start` fires once at the beginning and contains message metadata. `message_stop` fires once at the end and signals that the message is complete. Over raw HTTP, they arrive as Server-Sent Events:

```
event: message_start
data: {"type":"message_start","message":{"id":"msg_...","type":"message",...}}

event: message_stop
data: {"type":"message_stop"}
```